**Worked example: scanned survey forms to a spreadsheet and a typeset report**

A garden society has a PDF of scanned English-language questionnaires and wants a workbook of answers plus a printed summary. An agent built on Claude Managed Agents (beta) does the job in a cloud sandbox, the Anthropic-hosted Linux container of a `cloud` environment, using only pre-installed tools.

1. **Split and inspect.** `qpdf` divides the large PDF into batches. Poppler's `pdftotext` shows whether any page already carries a text layer.
2. **Rasterize.** Poppler's other utility, `pdftoppm`, turns the scanned pages into images. ImageMagick's `identify` reports their dimensions and `convert` cleans them up.
3. **Read the text.** `tesseract` performs optical character recognition. It comes with English language data, which matches these forms.
4. **Tabulate.** A Python script parses the answers with pandas and NumPy, draws charts with Matplotlib and writes the workbook with openpyxl. It must run under `python3` (3.11): those libraries, along with python-docx, python-pptx and pypdf, are pre-installed for that default interpreter only, and not for 3.10, 3.12 or 3.13.
5. **Publish.** TeX Live typesets the summary through `latexmk`, `pdflatex` or `xelatex`. `pandoc` converts the notes to another document format, and headless LibreOffice converts the Office files. If the society later adds recorded interviews, `ffmpeg` is there for audio and video.

**Sizing the batches.** The sandbox runs Ubuntu 24.04 LTS on x86_64 (amd64) with up to 8 GB of memory and up to 10 GB of disk. Page images from step 2 count against that disk space, so the agent's instructions tell it to finish one batch and delete its images before starting the next.